# Briefing: What a Team Needs Before Adopting the Zoom Video SDK UI Toolkit

**Subject.** The Zoom Video SDK UI Toolkit is a prebuilt library that renders video conferencing on the web. The requirements below are those stated by the `ui-toolkit/web` reference skill of the Zoom plugin, a partner-built Claude plugin in the anthropics/knowledge-work-plugins repository.

**Four prerequisites.**

1. Zoom Video SDK credentials, obtained from the Zoom Marketplace.
2. A React version compatible with the installed UI Toolkit package. The skill says to check the package's peer dependencies and notes that React 18 is common.
3. Server-side generation of the JWT, the signed token used to join a session.
4. A modern browser with WebRTC support.

**Backend work.** The third item means that a server is part of the project. The skill treats this as required: JWT tokens are produced on the server, and the Video SDK secret must never be exposed client-side.

**Browser floor.** The skill's support table gives these minimum versions:

| Browser | Version |
|---|---|
| Chrome | 78+ |
| Firefox | 76+ |
| Safari | 14.1+ |
| Edge | 79+ |

**Known React issue.** Among its common issues the skill lists a `peer react@"^18.0.0"` error. Its remedy is to use whichever React version the installed UI Toolkit package requires, found by reading that package's peer dependencies. React 18 is described as common, so the installed package is what settles the version.